A project that still builds with Go 1.24 or an older release falls short of what Anthropic's client library for Go needs. The minimum is Go 1.25. That library, through which Go applications send requests to the Claude API, is the Anthropic Go SDK, and a team on an earlier Go version has to move to 1.25+ to meet its requirement.